**I'm drafting our upload form with fields for name, description, version and about 8,000 characters of notes. Anything wrong with that plan?**

Two things need to change. First, `POST /v1/organizations/plugins` in the Claude Enterprise Plugins API takes a `multipart/form-data` body with three fields: `files[]`, an optional `marketplace_id` and optional `release_notes`. Name, description and version are not among them, because the plugin's `name`, `display_name`, `description` and `manifest_version` come from the uploaded files. Set those values in the manifest, `.claude-plugin/plugin.json`, before you upload. Second, `release_notes` holds up to 5,000 characters, so your notes must be shortened. They appear in claude.ai's version history and are returned on the version. The request needs an Enterprise Admin API key with `write:plugins`.